On a Tuesday morning, a developer at an event-ticketing company runs a script that adjusts how Claude treats outside visitors in Slack. Support staff soon report that work Claude had in progress stopped in several channels.

The script changed the guest policy, `guest_policy` in the Claude Tag API. This setting determines what Claude does while a Slack guest is present. The API is in beta and available to Claude Enterprise organizations only.

Changing the policy can end Claude's running sessions, and the reach depends on the level. A change on a channel can end the sessions in that channel. A change on a workspace can end sessions in every channel that inherits the policy, meaning those without their own value.

Before sending a value such as `{"guest_policy": {"type": "restrict"}}`, the developer should check which level the request targets and expect interruptions there.